An empty value in a Claude Code plugin's `.local.md` settings file can be replaced with a default using bash's `${VAR:-default}` form. For the sample fields `enabled`, `mode` and `max_size`, the fallbacks are `ENABLED=${ENABLED:-true}`, `MODE=${MODE:-standard}` and `MAX_SIZE=${MAX_SIZE:-1000000}`, each applied as soon as the field has been read from the YAML frontmatter. The technique appears in the complete example that ends the parsing-techniques reference of the plugin-settings skill, part of Anthropic's plugin-dev toolkit.